Prompt chaining, parallelization and routing, the three multi-LLM workflows in the Claude Cookbook notebook "Basic workflows" (Anthropic, December 2024), each come with a trade-off. A multi-LLM workflow uses several large language model calls for one job, and the notebook says these patterns trade off cost or latency for potentially improved task performance. The improvement is described as potential, so it is not a guaranteed result. The Python implementations shown there are samples rather than production code.